**Pull request description: add a Bedrock client to the Rust product-catalog tagger**

**Summary.** The tagger now calls Claude Opus 4.6 (`us.anthropic.claude-opus-4-6-v1`) on Amazon Bedrock's `bedrock-runtime` endpoint through Anthropic's Rust SDK. It authenticates with a bearer token in place of AWS credentials.

```rust
use anthropic::{
    platforms::bedrock,
    types::messages::{MessageCreateParams, MessageParam},
};

#[tokio::main]
async fn main() -> anthropic::Result<()> {
    let client = bedrock::ClientBuilder::from_env()
        .auth(bedrock::Auth::ApiKey("your-bearer-token".into()))
        .region("us-west-2")
        .default_header("anthropic-version", "bedrock-2023-05-31")
        .build()?;

    let params = MessageCreateParams::builder()
        .model("us.anthropic.claude-opus-4-6-v1")
        .max_tokens(1024)
        .messages([MessageParam::user("Hello!")])
        .build();
    let message = client.messages().create(params).await?;
    println!("{}", message.text());
    Ok(())
}
```

**Please keep the `default_header` line.** The Rust client needs `anthropic-version` set to `bedrock-2023-05-31` for any model numbered 4.6 or lower, and this model is one of them.

**Removed in this change**

- Product photos passed as URL sources, and spec sheets passed through the Files API. `bedrock-runtime` supports neither input source, and the URL restriction covers images and documents alike.
- The web search step that looked up brand names and the web fetch step that read vendor pages. Both are server-side tools, a category this endpoint doesn't support. Code execution and advisor belong to the same category.

**Ideas ruled out.** A reviewer suggested connecting the inventory system through the MCP connector and packaging tagging rules as Agent Skills. Neither is available on `bedrock-runtime`, and programmatic tool calling is unavailable too.

**Follow-up ticket.** Set up activity logging before release. Anthropic recommends logging on at least a 30-day rolling basis, so that a team can understand its activity and investigate any potential misuse.